**Glossary: terms for Claude agents that outlive one context window**

These terms come up when prompting current Claude models, including Claude 4.6 and later models and Claude Haiku 4.5, for work that spans several context windows.

**First-window prompt.** The prompt used only for the very first context window. Its purpose is to set up a framework: Claude writes tests and creates setup scripts. Later windows get a different prompt, which has Claude iterate on a todo-list.

**Setup script.** A convenience tool, for example `init.sh`, that you encourage Claude to create. It gracefully starts servers and runs test suites and linters, so that Claude does not repeat that work each time it continues from a fresh window.

**Fresh start.** Beginning with a brand new context window when the old one is cleared, as an alternative to compaction. It deserves consideration because Claude's latest models are extremely effective at discovering state from the local filesystem. If you choose it, be prescriptive about how Claude should begin.

**Structured state.** Information with a defined shape, such as test results or task status. Store it as JSON or in another structured format, which makes the schema requirements explicit to Claude. A `tests.json` file is the typical case.

**Progress notes.** Freeform, unstructured text for general progress and context, kept in a file such as `progress.txt`.

**Git checkpoint.** A point in the repository's history that can be restored. Git also supplies a log of what has been done, and Claude's latest models perform especially well at using git to track state across multiple sessions. A startup instruction can combine it with the two files above: "Review progress.txt, tests.json, and the git logs."